**Adding, grouping and reassigning devices through Zoom's API**

Assigning a Zoom device to a group uses `PATCH /devices/{deviceId}/assign_group`, whose operation ID has the spelling `assginGroup`, and changing device association uses `PATCH /devices/{deviceId}/assignment`. ZDM group info comes from `GET /devices/groups`. A new device is added with `POST /devices`, and `GET /devices` lists devices. On `/devices/{deviceId}`, GET returns device detail, PATCH changes the device and DELETE deletes it. All of these fall under the Devices tag of the Zoom Meetings API in the Meetings reference of the partner-built Zoom plugin, in Anthropic's anthropics/knowledge-work-plugins repository.